Once Claude has copy edited one part of a trial forecast report, its reply should consist of the edited markdown and nothing more, with the heading of the input part repeated as the opening line. Anthropic's Clinical Trial Forecast skill states this output format in its copy-editing prompt, `copyedit_section.md`, which calls the single returned item `section_markdown`.